**I wrote my MCP server from scratch, no official SDK. Will I get a heads-up before a feature I use is removed?**

Only if you read the changelog. SEP-2596, the Model Context Protocol's feature lifecycle and deprecation policy (created 2026-04-17), delivers the deprecation warning through its Tier 1 SDK obligations, which place it in the official SDKs. The SEP acknowledged the consequence: implementers who neither use an official SDK nor follow the changelog receive no warning before removal. It named a wire-level deprecation signal as something that would close this gap but left it outside its scope. For a hand-rolled implementation, that makes the specification changelog the place to watch for features entering the Deprecated state.